**How to write a domain reference doc for an analytics agent**

Anthropic's June 3, 2026 article "How Anthropic enables self-service data analytics with Claude" includes a skeleton for per-domain reference docs. These docs are written for retrieval by an LLM and are loaded through a skill, which in Claude Code is a folder of markdown the agent reads on demand.

```
# [Domain] Tables

## Quick Reference
### Business Context — [what this domain means in plain words]
### Entity Grain — [what one row represents]
### Standard Hygiene Filter — [the filter every query in this domain applies]

## Dimensions
- [How the key dimensions are encoded, and how the same concept is named
  differently across tables]

## Key Tables
### [table_name]
- **Grain**: [...] · **Scope/exclusions**: [...]
- **Usage**: [when to use it, when NOT to, join keys, required filters]
[... one short section per governed table ...]

## Gotchas
- [The wrong-answer modes a senior analyst would warn you about]

## Best Practices / Common Query Patterns
- [Default choices, standard cuts, worked patterns where the exact query
  form is the hard part]

## Cross-References
- [Neighboring domain docs that own adjacent questions]
```

To fill it in:

1. Complete the Quick Reference first: the domain's meaning, what one row represents, and the filter that all queries apply.
2. Give each governed table a single short entry under Key Tables. State its grain, its scope and exclusions, and its usage, including the cases where it should not be used.
3. Under Gotchas, record the ways an answer goes wrong that a senior analyst would warn about.
4. Use Cross-References to name the neighboring docs that own adjacent questions.
5. Stop refining when it stops helping. Anthropic's data team reported three consecutive net-negative iterations when it stacked extra rounds of doc refinement past a certain point; the docs were getting longer, not better. The team recommends keeping a short list of such failed experiments so nobody repeats them. Its list also includes moving the adversarial reviewer to a cheaper model to cut latency, which gave up most of the accuracy wins for no real speedup.